Browser controls on Claude Team and Enterprise plans let an organization decide how Claude browses the web. There are two browsers to choose from: the browser built into the Claude desktop app, and the Claude in Chrome extension. An organization can turn on the built-in browser, Claude in Chrome, or both. Turning the built-in browser off does not affect Claude in Chrome.